**My reference photo shows a product box with words printed on it, and Seedance keeps repeating those words as a caption over the video. Is there a fix?**

The QuickDesign skill describes this case. When a reference image contains text, such as signage, product packaging or a mural with words, Seedance sometimes extracts that text and redraws it as a caption-style overlay. The skill's fix is one explicit pin, an extra prompt sentence that restricts on-screen text to what the image already holds:

```
Only the text that exists in @Image1 itself — no additional text overlays.
```

Use the pin in addition to the skill's standard line, which stays in the prompt:

```
No music score. No subtitles or on-screen text.
```